A furniture maker sends two kinds of requests through one workspace on Claude Platform on AWS: an internal design-spec reviewer and a nightly job that tags product photos. The developer plans to add a flag in the application so that extra safeguards apply only to the reviewer's calls, or only to one model.

Enterprise Frontier Safeguards (EFS), which is in beta, is scoped to the workspace instead. Once it is turned on for a workspace, it applies to every request to every model there, so the photo-tagging job would be covered too. To apply EFS to just some of the traffic, the team splits it across workspaces. The design-spec reviewer moves to a new workspace with EFS on, and the tagging job stays in a workspace without it. The Default Workspace can't be the EFS one.